Conversations in which a person waits between turns can make the default prompt cache on the Claude API, which lasts 5 minutes, the more expensive choice. In Anthropic's measurements, that default ran 54% costlier when a tenth of turns came after a pause, and the gap roughly vanished when only a twentieth did. The option that pays off in the first case, without affecting quality, is the 1-hour cache duration.